**Finding Settings in Claude for iOS**

*My Claude iPhone app has the new design and I'm a bit lost. How do I get to the settings for how things look?*

In the refreshed look on Claude for iOS, start from the side menu. Open it and tap the gear, or your initials or photo, and Settings opens. From there, tap "Appearance." That screen includes "Response font," where you choose the typeface for Claude's responses, either "Anthropic Sans" or "Anthropic Serif." You might not see an Appearance entry at all. In that case, "Response font" is on the main Settings list.